`violation` is the `determination` value that confirms misuse in a Safety Case response for Enterprise Frontier Safeguards (EFS) on Amazon Bedrock. A Safety Case is raised when automated review flags Claude transcripts. Alongside `violation`, the reviewer fills `policy_categories` by copying from the Case the categories they confirmed, with a limit of four. The category `other` covers a violation that none of them fits:

```json
{
  "schema_version": 1,
  "case_id": "<id from the Case file>",
  "submitted_at": "2026-12-17T19:12:40Z",
  "determination": "violation",
  "policy_categories": ["other"],
  "verdicts": []
}
```